**Authentication for federation issuer and federation rule endpoints**

The federation issuer and federation rule endpoints of the Claude API are beta endpoints located under two base paths:

```
/v1/organizations/federation_issuers
/v1/organizations/federation_rules
```

Each of them requires an OAuth access token with the `org:admin` scope. Admin API keys are not accepted. The requirement covers read calls, such as listing or getting an issuer or rule, as well as calls that create, update or archive one.